About 10 seconds is the gap the Zoom plugin recommends between a JWT's iat (issued-at) and exp (expiry) values, while iat itself may be as much as 2 hours in the past. Checking JWT generation against those figures is its remedy when an invalid signature stops a Zoom SDK join. A join can also fail because the meeting is not found, in which case the meeting number may be wrong or the meeting may be over. Both cases are rows in "SDK Logs & Troubleshooting", in Anthropic's knowledge-work-plugins repository.